A sell-side associate covering a mid-cap company had pages of notes on where future growth would come from and could not decide which pictures would carry the argument. The report template (`report-template.md`) of the initiating-coverage skill, part of the equity-research plugin in Anthropic's `anthropics/financial-services` GitHub repository, settles the question for the Growth Outlook section on pages 18-20. It assigns that section four charts. A revenue bridge, drawn as a waterfall, shows the drivers that move revenue. A line chart tracks how market share evolves. A timeline lays out the product roadmap, and a map with a timeline shows geographic expansion. The associate sorted her notes into those four groups, one for drivers, one for share, one for products and one for regions, and built a chart for each, placing every one inside the text of the section.